# Welcome Note: Your First Week Watching Workflow Runs

You asked where our service hears about workflow runs, so here are the basics. We use Claude Managed Agents, which is in beta (header `managed-agents-2026-04-01`). An agent writes a workflow, a program that runs many other agents, and a workflow run is one execution of that program.

Don't look for a webhook. Run events never trigger one. They arrive on the session's event stream, meaning the primary thread's stream, and listing the session's events returns them too. The run's threads report their status on that same stream.

The first event you'll see is `workflow_run.created`. It holds the `workflow_run_id`, a `name`, a `description` and `phases`. The `phases` list is always there but may have no entries, and each entry has an `id`, a `name` and a `description`. A description that the workflow didn't supply is `null`. The model wrote this text, so wording from the request can show up in it, although the server sometimes assigns the run's `name` instead.

Resist marking the run as working at that point. Work starts with `workflow_run.status_running`, which can trail `created` by a while. A run that begins paused might send `workflow_run.status_idle` first, and that event gives no reason.

From `created` onward the run is open, whether it's running or idle (paused). Only `workflow_run.status_ended` closes it, and no `workflow_run.*` event for that run follows it.

A running run gets there in one of five ways:

1. Its workflow completes.
2. The agent stops it.
3. It fails.
4. Its lifetime passes.
5. The session is archived.

An idle run doesn't have to resume before it ends. The agent stopping it, or the session being archived, are two examples.